To block a tool call in Claude Code and tell Claude the reason, have your PreToolUse hook write the explanation to stderr and exit with code 2. Claude receives that message as feedback and can change its approach. Letting the call go ahead normally takes exit code 0. A hook that exits with some other value, such as 1, will not prevent the action; the user sees a non-blocking error and the tool call continues.